Linked billing app setup, done once in the Claude Console for this beta feature of the Claude API, leaves the developer with a defined set of results. The app has a client ID, client authentication toward `auth.claude.com`, an operator service account, which is the account that bills linked customers, and a default workspace. Along the way the developer also makes one choice: whether the app gets refresh tokens.